A postdoc in ecology keeps her grant drafts and reading notes in Claude, while her data analysis lives in a separate research app. Switching between the two all day, she wonders whether they will ever sit in one place.

On December 15, 2026, Anthropic announced that Claude Science, its product for scientific research, was moving from a standalone app into Claude on web and desktop. The core features come along: searching scientific databases, running hours-long analyses and GPU jobs on a researcher's own computing clusters, and turning raw data into reproducible figures. As a result, researchers can use Claude Science alongside their other projects and tools in Claude. For the postdoc, that means opening Claude on the web or on her desktop and doing the analysis there, next to the rest of her work.